To get a warmer, more conversational voice, a prompt can include "Use a warm, collaborative tone. Acknowledge the user's framing before answering." That kind of adjustment may be needed after switching models, since long-form prose can read differently on a new one. Teams whose product depends on a specific voice should therefore retest their style prompts against the baseline writing of Claude Sonnet 5 when they adopt it.